For each family tree, a genealogy service keeps a single research conversation going for months. With the underlying Claude model nearing its end date, the developer plans to swap a newer model into those conversations where they stand.

Claude Managed Agents (beta) doesn't allow that swap. Each conversation is a session, which stores its history server-side, and an existing session can't change its model. Updating the agent definition affects the next session that is created and leaves running ones alone. After the model of a session's agent is retired, every new turn fails with a `session.error` event of type `model_request_failed_error`.

The remedy is a fresh session. The developer updates `model` on the agent, then creates a new session with the updated agent for each family tree, using `client.beta.sessions.create()` in the Python SDK. She schedules this work ahead of the retirement date shown on the Model deprecations page.